An administrator whose organization runs Code sessions on several macOS or Linux SSH hosts needs to know which machine ran the wrong Claude Code version. Claude Desktop on 3P gives that answer when the corporate launcher, the organization's program for starting Claude Code, runs a version that the app doesn't accept. For a session over SSH, the host's name appears in the title of the resulting card, for example `Your organization's launcher didn't start Claude Code` or `Your organization's launcher started a different Claude Code version`.